# Advice column: "My ticket tagger ran Claude Opus 5 with thinking off"

*My Python service tags tickets with short Messages API calls to Claude Opus 5. It disables thinking, forces a tagging tool, caps `max_tokens` tightly, and reads `content[0].text` on a second, tool-free call. What survives a move to Claude Fable 5.2?*

Most of the request survives. Claude Fable 5.2 keeps the Messages API and tool use patterns of Claude Opus 5, along with the 1M token context window, 128k max output tokens and mid-conversation system messages. The existing restrictions on prefill and sampling parameters also stay. Start with the ID:

```python
model = "claude-opus-5"  # Before
model = "claude-fable-5-2"  # After
```

The thinking switch has to go. Claude Opus 5 took `thinking: {type: "disabled"}` at effort `high` or below. Claude Fable 5.2 always runs adaptive thinking, in which the model determines when and how much to reason, and it returns a 400 error for that setting at every effort level. Remove the field. A lower effort level is now your control over token spend.

Your tight cap needs another look, because `max_tokens` covers thinking and response text together.

Your positional read also needs replacing, since `thinking` blocks precede the answer. Select by type, where `content` is the response's list of blocks:

```python
text = "".join(b.text for b in content if b.type == "text")
```

Finally, the forced tool fails. The `tool_choice` types `any` and `tool` work on Claude Opus 5, and Claude Fable 5.2 rejects each with a 400 error. Send `auto` with an explicit instruction and `strict: true` tools, or use JSON outputs. With customer-managed encryption keys, neither strict tools nor JSON outputs is available, so validate the tool input yourself.